**Q: My habit is to prototype on the fastest model and upgrade only if quality suffers. Same approach for a Claude customer service agent?**

Anthropic's suggestion runs the other way: begin with Claude Opus 5.6. Picking a model for support means trading off cost, accuracy and response time, and Claude Opus 5.6 offers a balance of all three. It also suits even the most complex support scenarios, the ones that need deep reasoning across long, multistep conversations.

Speed is something you adjust afterward. If replies need to be quicker, lower the effort level first. Try Claude Haiku 5.5 if retrieval-augmented generation (RAG), tool use or long prompts still make replies too slow.